Kenji had just inherited an unfamiliar billing system. He chose a strong model for his Claude Code session and turned on extended thinking, then wondered whether those choices reached the work that Claude passed to helpers, or whether helpers used something lighter.

Before Claude Code 2.1.198, the built-in Explore agent ran on haiku. That release changed Explore to inherit the main session's model, capped at opus. Kenji's model choice therefore carries over to Explore, up to that ceiling.

His thinking settings carry over as well. Since 2.1.198, subagents (the agents that take on delegated tasks) and context compaction both inherit the session's extended thinking configuration. The changelog describes this as improving output quality on delegated tasks. On 2.1.198 or later, the settings Kenji makes for his main session are what Explore, the other subagents and compaction draw on in these ways.